**Q: Does the management step of initiating-coverage look at the board and insider stakes too? I believe it goes past executive bios.**

That's right. In the company research workflow of the initiating-coverage skill, from the equity-research plugin of Anthropic's anthropics/financial-services repository, Step 3 (Management Research) ends with a governance assessment. It examines four things: board composition and independence, key board members and their backgrounds, insider ownership percentage, and executive compensation structure. For a public company, the workflow lists the DEF 14A proxy statement as the filing that provides executive compensation and board composition, so that document bears on two of the four items.